The pitch-deck skill in Anthropic's financial-services repository defines alignment principles for boxes on investment banking slides, split by how the boxes are arranged. Vertically stacked boxes must have identical left margin position, bullet indentation, text start position and box width. Horizontally adjacent boxes must have identical top position and internal padding, and their height must also be identical where possible.